# Buffering and classification of inline comments in Claude Code Action

Claude Code Action, the GitHub action in the anthropics/claude-code-action repository, leaves feedback on specific code in a pull request through a tool named `mcp__github_inline_comment__create_inline_comment`. A call to this tool does not always produce a visible comment at once. If the call omits `confirmed: true`, the action buffers the comment, meaning that it holds the comment back instead of posting it.

Held comments wait until the session ends, and then they are classified. Classification sorts them into two kinds. Real review comments are posted to the pull request, while test or probe comments are filtered out. The repository's solutions guide gives the reason for this design: it prevents test comments written by subagents from reaching pull requests.

Two conditions change the outcome.

The first is an early end to the run. A run can be cancelled, time out or crash before the buffered comments are handled, and in each of those cases the buffered comments are not posted. A real review comment that was held back therefore never appears on the pull request.

The second is a custom `ANTHROPIC_BASE_URL`. When the action runs with one, buffered comments are posted without being classified. The step that separates real comments from test or probe comments is skipped in that configuration, so it offers no filter against subagent test comments.